# Troubleshooting the Claude for Government Analytics API

The Analytics API (beta) reports an organization's token usage and estimated cost. These entries cover access, timing, and missing data.

**The API can't be used yet.** It is off until someone enables it in the organization admin portal: **Settings > Config**, then **Analytics API** under **Admin Console**, then the switch and **Save changes**. The admin API key must have **Usage and cost reports** selected. If the setting reads **Locked by your tenant**, ask a tenant administrator, who alone can change it.

**The client gives up waiting.** Responses can take close to a minute, so raise the timeout to at least 60 seconds. While reviewing the client, confirm that it sends the key in `x-api-key` and, during the beta, `anthropic-beta: analytics-usage-cost-2026-08-24`.

**A filtered request comes back empty with no error.** Check the spelling, because a mistyped model name or member ID yields no rows and no error. Copy `models[]` values as the response names them and take `actor_ids[]` from its `user_id` fields, up to 100 of each. The `products[]` values are `desktop` (Claude Desktop), `claude_code` (Claude Code), and `m365` (Claude for Microsoft 365).

**Today is absent from daily rows.** For daily rows, both ends of the range are rounded down to midnight UTC, so an `ending_at` of this afternoon becomes the start of today. Send tomorrow's date at `00:00:00Z`. Requests without daily rows round down to the hour.

**Days don't match local time.** Daily rows span midnight to midnight UTC regardless of the offset in the request.

**A day is skipped.** A day, hour, member, product, or model without usage gets no row. Treat the gap as zero if the period ends at or before the response's `data_refreshed_at`, the time that the figures run up to.